Eight cents separates the cheaper outcome from the dearer one when Claude Opus 5.5 declines 20,000 uncached input tokens before producing output and Claude Opus 4.8 supplies a 1,000-token answer. That $0.08 USD is the refusal's charge, owed only if the refusal is billed; it lifts the total from $0.125 to $0.205. The retry's $0.125 stays fixed. These figures assume an equal input token count on the two models and form Anthropic's worked example of refusals and fallback pricing on Claude Platform.